A task such as cleaning up a CSV of prices only works if the agent can open that CSV. In Claude Managed Agents, which is in beta on Claude Platform, the developer meets this need with two actions: upload the file, then mount it in the sandbox. Once mounted, it is there for reading and processing. The capability goes by the name adding files.